**Q: Our target selection committee has a risk-benefit discussion coming up for an anti-inflammatory programme. I thought Open Targets only covered disease associations. Can Claude pull safety information from it too?**

Yes, safety data is available and can inform target prioritization. With the Open Targets connector enabled in Claude, you could ask:

```
Are there known safety events associated with targeting PTGS2?
```

The Open Targets Platform returns safety information drawn from multiple sources. You can explore that information in more detail with follow-up questions, and you can compare it across different targets. For a committee weighing several candidates, this means asking about each protein's safety profile and comparing the results.